At a mobile phone carrier, a solutions architect has been asked to design an AI agent for customers choosing plans. He assumes that material on AI in commerce will be about physical goods in a shopping cart, and he wonders whether Anthropic has shown anything for a business like his.

It has. Anthropic's on-demand webinar "Building Claude Commerce Agents" covered reference implementations of commerce agents in four industries: retail, travel, telecom and entertainment. His carrier falls under telecom. A colleague working for an airline or a cinema chain would find travel and entertainment on the same list.

Ali Shazal of Applied AI at Anthropic unpacked these reference implementations as part of his walk through Anthropic's new blueprints for consumer and merchant agents. The architect can watch the session from its page at https://claude.com/resources/webinars/building-claude-commerce-agents.